**How to Write an Ordered Workflow Skill and Get It Uploaded**

Sequential workflow orchestration is Pattern 1 in Anthropic's "The Complete Guide to Building Skills for Claude." Use it when users need a multi-step process carried out in a specific order.

**1. Write numbered steps.** The guide's sample onboards a new customer. Each markdown step names an example MCP tool, meaning a call to a connected service:

```markdown
## Workflow: Onboard New Customer

### Step 1: Create Account
Call MCP tool: `create_customer`
Parameters: name, email, company

### Step 2: Setup Payment
Call MCP tool: `setup_payment_method`
Wait for: payment method verification

### Step 3: Create Subscription
Call MCP tool: `create_subscription`
Parameters: plan_id, customer_id (from Step 1)

### Step 4: Send Welcome Email
Call MCP tool: `send_email`
Template: welcome_email_template
```

**2. Apply the pattern's four techniques.** The guide lists explicit step ordering, dependencies between steps, validation at each stage, and rollback instructions for failures. In the sample, Step 3 depends on the customer ID produced in Step 1, and Step 2 waits for the payment method to be verified.

**3. Check the filename.** If the upload returns "Could not find SKILL.md in uploaded folder," the file is not named exactly SKILL.md. Rename it, keeping in mind that the name is case-sensitive, and confirm that this command shows SKILL.md:

```
ls -la
```

**4. Check the frontmatter.** Frontmatter is the YAML block holding fields such as the skill's name and description. An "Invalid frontmatter" error points to a YAML formatting issue. The guide shows this as a correct block:

```yaml
---
name: my-skill
description: Does things
---
```